# Required versus left open: conveying a work under the GNU GPL v3.0

Sections 6 and 7 of the GNU General Public License v3.0 pair several duties with limits or options. The License is reproduced for FFmpeg 7.0.2 in THIRD_PARTY_NOTICES.md of the anthropics/skills GitHub repository. "Corresponding Source" is the source code needed to generate, install, run and modify a work. A "User Product" is a consumer product or something designed or sold for incorporation into a dwelling.

| Topic | What is required | What is left open |
|---|---|---|
| Distributing object code | Under 6(e), a peer-to-peer conveyor must inform other peers where the object code and Corresponding Source are offered to the general public at no charge under 6(d). | A separable portion whose source code is excluded from the Corresponding Source as a System Library need not be included. |
| Installation Information | Where owed, it covers the methods, procedures, authorization keys or other information required to install and execute modified versions in a User Product from modified Corresponding Source. | It brings no duty to continue support service, warranty or updates for a work the recipient modified or installed, or for the User Product concerned. |
| Modified code in operation | The information must suffice to ensure that continued functioning is never prevented or interfered with solely because modification was made. | Network access may be denied when the modification itself materially and adversely affects the network's operation or violates its communication rules and protocols. |
| Additional permissions (exceptions from License conditions) | Placing them on material you added requires that you have or can give appropriate copyright permission. | When conveying a copy, you may remove them from that copy or any part of it. |

Section 7 also notes that additional permissions may be written to require their own removal in certain cases when you modify the work.